A game developer named Tomás wrote a small helper that reads build logs and reports the failures. He switches models in his main conversation often, and he sees the helper change along with it. He would like the helper to stay on one model.

The helper is a custom subagent in Claude Code, an assistant that works in its own context window. By default, a subagent you define uses the same model as the conversation that starts it, which explains what Tomás sees. To pick the model himself, he adds the `model` field to the subagent's definition:

```yaml
---
name: log-reader
description: Reads build logs and reports failures
model: haiku
---
```

The field isn't absolute: a `model` parameter that Claude passes when starting the subagent takes precedence over it.